A meeting-notes product is about to let Claude finish long write-ups across several Claude API requests, and its developer is filling in an internal table of features with a column for zero data retention (ZDR) eligibility. The product also uses message threads and a nightly batch job.

The continuation feature is Resumable Messages, a beta enabled with the `resumption-2026-10-08` header, in which a paused turn returns a resumption token. The table entries are:

- **Resumable Messages:** eligible for ZDR. The chosen model's own data retention requirements still apply, so the feature's eligibility does not override them.
- **Message threads:** not eligible for ZDR, with or without Resumable Messages.
- **Message Batches:** not eligible for ZDR, with or without Resumable Messages.

A "yes" in the first row therefore does not carry over to write-ups that run through message threads or the nightly Message Batches job.